An oral-history archive has 700,000 words of interview transcripts, and a volunteer developer's upload check approves anything under 750,000 words as fitting into a million tokens. The rule was written for an older Claude model, and the archive now uses Claude Opus 5.6.

The check is out of date, because the number of words per token depends on the tokenizer, the component that splits text into tokens. On Claude's current tokenizer, introduced with Claude Opus 4.7, 1M tokens is roughly 555k words or 2.5M Unicode characters. Models from before that tokenizer fit about 750k words in 1M tokens.

At the current ratio, 700,000 words exceed the 1M-token context window of Claude Opus 5.6, so the collection has to be divided. The threshold should drop to around 555k words, with some margin, since these figures are approximate.